An ML engineer who wants to prototype an AI agent for science quickly, or bring scientific data into an ML workflow, needs domain-specific tools to work with. The same holds for data scientists and for platform and infrastructure engineers. These groups can get such tools in Claude with no custom development through the ToolUniverse integration, which is installed as a desktop extension in the Claude Desktop App.